**I don't fully trust our conversion numbers. Can Adspirer Marketing Analytics & Attribution check whether the tracking setup is working?**

It can, through its conversion-tracking audits. In an audit, the Adspirer Marketing Analytics & Attribution plugin from the Claude marketplace verifies that your tracking is firing and is configured correctly. The check covers GA4 (Google Analytics), Google Tag Manager, the Meta Pixel and Conversions API, and the conversion actions on each platform. The purpose given in the listing is to catch problems before you make budget decisions on numbers that are wrong. Because the plugin is read-only, it verifies the setup but cannot modify it. Its tool list includes `audit_conversion_tracking`.